**From a customer's AWS details to a registered bucket in Python**

A customer's AWS account ID, bucket name and region go into `provider_config` as `account_id`, `bucket_name` and `region`, next to `"type": "aws"`. Add a `display_name` and their user profile ID, then read `storage.id` and `storage.status.type` from the result. For Enterprise Frontier Safeguards (EFS) on Claude Platform, the Python SDK method that does this is `client.beta.organization.external_storage.create`:

```python
client = anthropic.Anthropic()

aws_config = {
    "type": "aws",
    "account_id": "444455556666",
    "bucket_name": "exampleco-claude-retention",
    "region": "us-east-1",
}

storage = client.beta.organization.external_storage.create(
    display_name="Example Co retention",
    user_profile_id="uprof_011CZkZCu8hGbp5mYRQgUmz9",
    provider_config=aws_config,
)

print(storage.id, storage.status.type)
```